Half an hour after closing a notice about getting support, Tomasz, a long-haul driver on his rest break, changed his mind. He kept typing similar messages to Claude, hoping the notice would come back with its links. It didn't.

This is how Claude's crisis support banner works: once a person has seen it, it won't appear again for about two hours. Tomasz doesn't need to wait or try to trigger it, because the help is always reachable outside the banner. To talk with a trained person, he can find a crisis helpline at claude.findahelpline.com. To write a safety plan, a short personal guide for getting through thoughts of suicide or self-harm, he can go to the website of Koko, the nonprofit that provides that tool. If he is in immediate danger, he should contact emergency services.